**Defense Access for Individuals: eligibility and personal use**

Defense Access for Individuals is the part of Anthropic's Cyber Verification Program (CVP) that governs grants held by one person. Individuals are eligible for Defense Access only. The grant holder is the only person who may use the access, so shared sign-ins or sessions are not permitted, nor are browser extensions or proxy tools that expose the session to others. From the All Access Levels requirements, three apply to an individual: Incident Reporting, Cooperation, and Ongoing Review.